Suppose an Azure Kubernetes Service (AKS) pod cannot trade its Microsoft Entra token for Claude API access. Decode the token and ask four questions. Does `iss` equal the registered `issuer_url`? Is the token's lifetime within the issuer's `max_jwt_lifetime_seconds`? Does `aud` equal the federation rule's `audience`? Does the token carry every claim the rule matches on? If a matched claim is missing, the rule can never pass. These checks cover issuer mismatch, token lifetime, audience mismatch and claim name mismatch, the most common Azure-side causes of a failed Workload Identity Federation exchange.